**What are MCP's community groups actually for?**

*New here. Why split into groups instead of having everyone talk in one place?*

SEP-1302, a Model Context Protocol proposal created on 2025-08-05 and preserved as a Final historical record, gave two purposes for Working Groups and Interest Groups. The first is high-signal discussion: people who opt into notifications and meetings should find most content relevant, and should be able to contribute their experience and learn from others. The second is to create norms, expectations and single points of involved leadership so that collaboration progresses toward concrete deliverables that help MCP evolve. The proposal also intended this structure as the foundation for cross-group initiatives, such as maintaining a calendar of live meetings.